Ten matches is the cap on what a model gets back when it describes, in plain English, what it wants to do with a large API behind an MCP server, under the search + execute pattern of Anthropic's `build-mcp-server` skill. The line `rankActions(CATALOG, intent).slice(0, 10)` ranks the action catalog; simple keyword matching is enough to start, with embeddings as the upgrade when precision matters. Results include IDs, descriptions and parameter schemas. The read-only tool doing this, whose description says to call it first, is `search_actions`.